**Q: The Claude Cookbook has a table matching workloads to memory, clearing or compaction. My agent fits the "large, re-fetchable tool results" row, so is clearing settled as the answer?**

Not yet. The table in the Claude Cookbook's context engineering notebook names the primitive worth trying first for each workload characteristic. Its rows are hypotheses to test on your own agent, not answers, because every workload has quirks that a table can't capture.

For your row, tool-result clearing (dropping old tool output that can be fetched again) is the sensible first experiment. Your agent might still keep re-reading what was just cleared, or need past results in full for side-by-side comparison. Run it under a handful of configurations, including compaction (summarizing history) or the memory tool (persistent notes) where relevant, and compare task quality, latency and token spend.